A travel company runs an itinerary assistant through Microsoft Foundry (hosted on Azure). Each chat starts with a long cached system prompt. When a model refuses a request, the team's own code resends it to a second model, and the bill shows the conversation being cached all over again.

Fallback credit on Claude Platform addresses that cost. The refusal returns a token, and a retry carrying it is billed as if the conversation had been on the second model from the start. On Microsoft Foundry (hosted on Azure), the feature is in beta on the Messages API for four models: Claude Opus 5.5, Claude Opus 5, Claude Sonnet 5.6 and Claude Sonnet 5.5.

The team checks its models against that list, sends the `fallback-credit-2026-07-01` beta header on both the first request and the retry, and puts the refusal's `fallback_credit_token` on the retry.